Friday's plan at an auction-house catalogue startup is to install the software that lets Claude reach the lot-lookup tools, see whether it works, and check its authenticity afterwards. The developer also assumes that the check will need redoing differently if the team later swaps its single server for a cluster.

Both parts of the plan need adjusting for an MCP tunnel in Claude Enterprise. Verification of the release comes first, before anything is deployed. The step also does not vary by deployment method: it is the same for Docker Compose on a Linux host and for Helm on Kubernetes, so one written procedure serves both.

Each release lists versions and digests (`sha256:` identifiers) for its components. Release 3.0.0 of December 15, 2026 listed them for the Helm chart `tunnel`, the proxy image `tunnel-gateway` and the tunnel client image `tunnel-client`.